A wedding catering business wants to retire its printed prep sheets and let a Claude agent read orders from kitchen tools on the private network. The owner asks the developer whom they would call if the link failed on a Saturday.

MCP tunnels on Claude Platform can connect a workspace to those private Model Context Protocol (MCP) servers, but the terms matter here. The feature is a research preview on the Claude API, supplied "as-is". Anthropic commits to no uptime, no support and no continuity, and it may modify or discontinue the tunnels at any time. Underneath, the transport belongs to Cloudflare, a third-party network provider that makes no availability commitment for it either.

The developer adopts the tunnel for everyday lookups and keeps the prep-sheet print job scheduled as a fallback that doesn't depend on it.